Priya answers customer emails for a living. Before each reply she works out what the customer really wants, searches help articles, and digs up earlier conversations, which takes longer than the writing itself.

Kodif, a customer support automation platform, uses Claude in Amazon Bedrock to raise the productivity of support agents like her. Anthropic's Kodif case study describes the steps. Claude analyzes the incoming ticket, works out the customer's intent, and uses articles from the knowledge base, the company's collection of help content, to generate a response.

The system also brings in context from previous tickets and relevant documentation, so that responses are comprehensive. This is one of three ways in which Kodif uses Claude. The other two are autonomous agents for workflows like refunds and cancellations, and the analysis of ticket data for business intelligence.